A moving company rotated its encryption key while running a new release of its quote-estimating agent's server. The team has now gone back to the previous release without restoring a backup, and the log complains: `sealed under a different encryption key`.

This is a redeploy of self-hosted Claude Managed Agents, and the old server needs the keys from the rotation. Two variables carry them:

- `CMA_STORE__CREDENTIALS_ENCRYPTION_KEY` gets the newest encryption key.
- `CMA_STORE__CREDENTIALS_ENCRYPTION_KEYS_RETIRING` gets the value that the new release has for that same variable, if it has one. A restore from backup follows a different rule and uses the key that the server had at backup time.

The company runs Kubernetes, so the team sets the variables in the `cma-server-keys` Secret and starts the server again. A Docker Compose deployment would set them in the old `.env`.